Sharing one all-powerful login was the stopgap at a beekeeping supply shop. The owner, a contractor who checks results, and the backend of its order assistant all used it, and the developer wants to separate them. Claude Models on Google Cloud (Anthropic managed), the Claude API run by Anthropic and reached through a Google Cloud project, handles this through Google Cloud IAM. It has three predefined roles, and each one is granted on the project:

- `roles/claude.viewer` (Claude Viewer) is read-only.
- `roles/claude.user` (Claude User) includes everything Viewer allows and adds creating and changing workspace resources, such as sending messages.
- `roles/claude.admin` (Claude Admin) includes everything User allows and adds the permissions checked on the Anthropic organization.

Because each role contains the one before it, every identity needs only one. The contractor gets Viewer, the backend gets User, and the owner gets Admin.